**Code review: pairing grader start and end events in Managed Agents**

The change under review logs grading results for Claude Managed Agents (beta) outcomes, where a grader scores the agent's artifact against a rubric. It handles event payloads as Python dictionaries and keeps each `span.outcome_evaluation_start` event in `starts`, keyed by event ID.

```python
def on_end(event, starts):
    start = starts[event["outcome_evaluation_start_id"]]
    log(start, event["result"])
```

**Blocking: the lookup can fail.** A `span.outcome_evaluation_end` event does not always have a matching start. Whenever a `user.interrupt` arrives during an active outcome, the session emits an end event with the result `interrupted`, and this happens even when grading had not yet begun. In that situation `outcome_evaluation_start_id` holds an empty string instead of an event ID, and the line above raises `KeyError`. Check the value first:

```python
def on_end(event, starts):
    start_id = event["outcome_evaluation_start_id"]
    start = starts[start_id] if start_id else None
    log(start, event["result"])
```

**Related: do not assume every interrupt yields a result.** If the session is paused at its session budget, an interrupt is accepted and ignored. A caller that sends one in that state should not wait for `interrupted`.

**Suggestion: log more of the payload.** Beyond the start reference and `result`, the end event provides `outcome_id`, `iteration`, `explanation` and `usage`. The `usage` object breaks down into `input_tokens`, `output_tokens`, `cache_creation_input_tokens` and `cache_read_input_tokens`. The event also has its own `id` and a `processed_at` timestamp such as `2026-03-25T14:03:00Z`.

**Test request.** Cover all five values of `result`: `interrupted`, `failed`, `max_iterations_reached`, `needs_revision` and `satisfied`.